A plugin author builds a small table with two columns, "which plugin" and "where its listing request stands", but no single log record gives him both.

He is reading plugin directory submissions, which are requests to list a plugin in the public plugin directory, from the Claude API's compliance activity feed (`GET /v1/compliance/activities`). The two details live on different activity types. `platform_plugin_directory_submission_created` includes `plugin_name`, the name of the plugin being submitted. `platform_plugin_directory_submission_updated` includes `status`, a string giving the submission's status after that update.

Both activities carry the same kind of `submission_id` (for example "psub_01HX..."), so he can join them on it: the name comes from the created record, and the status comes from the updated records.